**Q: I want Claude to run Python against some files of mine through the API. Do I need to define my own tool for that?**

You don't have to define one. Anthropic provides the code execution tool, which lets Claude run Python. Pair it with the Files API: you upload your files with the Files API, add the code execution tool, and Claude runs Python on those uploaded files.

That makes it different from a tool you define yourself, where Claude calls the tool, your code runs it, and the result returns to Claude. The Claude Academy course "Tool use with the Messages API" teaches how to add the code execution tool as part of its coverage of the tools Anthropic provides.